A business that charges a nightly rate, a monthly fee or a tier price is pricing under another name, and the commerce-agents merchant agent (GitHub repository anthropics/commerce-agents) has a rule for that case: add to the existing field tuples and do not replace them. Three tuples are involved. The fields that the price cap reads are listed in `price_bearing_fields`, the fields barred from a free-form listing update are in `listing_update_blocked_fields`, and the fields that no staged change may ever touch are in `protected_fields`.